Refunds at a community theater's box office go through with no pause, and the developer wonders why, since she never told her Claude agent they were pre-approved. The refund function is a custom tool in Claude Managed Agents, meaning her application runs it. She left out `permission_policy`, so the tool got the default, `always_allow`.

The other two values are `always_ask` and `auto`. Each custom tool carries its own policy, written in its definition beside `input_schema`, so refunds can require approval while a seat lookup uses a different value.

```json
{
  "type": "custom",
  "name": "refund_ticket",
  "description": "Refund a ticket order to the buyer's card.",
  "input_schema": {
    "type": "object",
    "properties": {
      "order_id": { "type": "string", "description": "Order ID" }
    },
    "required": ["order_id"]
  },
  "permission_policy": { "type": "always_ask" }
}
```

Her client also has to check `evaluated_permission` on each `agent.custom_tool_use` event before it runs a call.